After each deployment, a bike-share operator's engineer opens the staging site's developer console and evaluates a snippet to see how many scripts the page loaded. She'd like her verification agent to run that snippet itself.

In the browser use tool (`browser_toolset_20260801`) on the Claude API, `javascript_exec` does this. It runs its `text` input as JavaScript in the page context, and the result is the value of the last expression, returned as text. A supported model such as `claude-opus-5-5` might send:

```json
{ "text": "document.scripts.length" }
```

Her browser code evaluates the script and returns the number in a `text` block. The member is off by default and should remain disabled unless it is needed; page content can contain text written to manipulate Claude. To turn it on, she sets `"javascript_exec": { "enabled": true }` in the toolset entry's `configs`.